**Self-correcting error messages from Agent Skill validation scripts**

A validation script bundled with an Agent Skill checks the agent's work or plan and reports what is wrong. Its errors work well when they carry enough information for the agent to self-correct. An example from a PDF form filling skill names the missing field and lists the real ones:

```text
Field 'signature_date' not found — available fields: customer_name, order_total, signature_date_signed
```

From that list the agent can see `signature_date_signed` among the form's fields and revise its plan.